`recipients`, under `mail`, and `url`, under `console`, control who gets risk detection emails from a self-hosted Claude Managed Agents server and where those emails link. Risk detection is the feature that reports new high-risk sessions and paused agents.

```yaml
mail:
  host: smtp.example.com
  from: cma-server@example.com
  recipients:
    - alerts@example.com
  username: mailer
console:
  url: https://cma.example.com
```

Every email goes to all the addresses in `mail.recipients`, and each recipient sees the others. The links point to the `console.url` address, here `https://cma.example.com`.